Every request from a crossword-clue generator fails with a 400 error once the developer points it at Claude Sonnet 5. The code sets a fixed number of tokens for reasoning, in this shape:

```text
thinking: {type: "enabled", budget_tokens: N}
```

This is manual extended thinking, and Claude Sonnet 5 does not support it. The mode was deprecated on Claude Sonnet 4.6 and is removed on Claude Sonnet 5, where sending it returns the 400.

Adaptive thinking combined with the effort parameter replaces it. The developer can delete the `thinking` field, because Claude Sonnet 5 requests without that field run with adaptive thinking. Depth is then tuned through effort, which trades intelligence against token spend and defaults to `high`. Since `max_tokens` is a hard limit on thinking plus response text, it should leave room for both.